**Q: I'd love a countdown in my Claude Code mod's pane that ticks even when nobody touches anything. How do I keep it fresh?**

Claude Code never reruns a `ui.render` hook on a schedule by itself, so start a timer in your module's `session.start` hook that requests redraws:

```javascript
on('session.start', async ($, e, next) => {
  $.clock.every(1000, () => $.ui.invalidate('ui.render'))
  return next(e)
})
```

The interval is given in milliseconds, so `1000` makes your `ui.render` hook run once per second. The same pattern works for a clock or for a value that comes from outside the session. When your module has a `session.start` hook already, put the `$.clock.every` line inside that existing hook.